**Choosing between Split Mode and Unified Mode in Zoom RTMS**

Zoom RTMS sends live session media to your server using a two-phase WebSocket design. A signaling WebSocket to the Signaling Server forms the control plane, and the media side, connected to the Media Server, forms the data plane. The signaling WebSocket is present in both connection modes, so the decision concerns how many media WebSockets to open beside it. The guidance here comes from the RTMS connection architecture reference in the Zoom plugin, found in the partner-built folder of anthropics/knowledge-work-plugins.

**Start from Split Mode, the recommended option.** Audio, video, transcript and screen share each get a dedicated WebSocket. The reference lists three advantages: every media type can reconnect independently, reliability is better, and faults are isolated.

**Consider Unified Mode in two situations.** In this mode a single media WebSocket carries all media types. The reference suggests it for real-time audio+video muxing, meaning combining the two streams, where sync matters. It also suggests it as a simpler implementation for small projects.

**Know why the choice exists.** The reference gives four reasons for separating signaling from media, and the last one is what makes Split Mode possible:

- Separation of concerns keeps control logic from interfering with media streaming.
- Independent scaling lets signaling servers and media servers scale differently.
- Fault isolation means that reconnecting media does not require re-authentication.
- Split mode support allows each media type to have its own connection.

A project that muxes audio and video in real time and depends on sync fits the case described for Unified Mode. A project that wants its transcript connection to recover independently of its video connection fits Split Mode.